**Planning to swap the coordinator's model per session for some experiments. The agent already passed validation, so any risk?**

There's one if your team pins an inference geography. Claude Managed Agents (beta) requires the `model.inference_geo` pin of the coordinator (the delegating agent) and of every roster member to be all the same value or all unset. The rule is checked when the agent is saved and again when a `model` override at session creation changes any pin. If your override leaves the team mismatched, `sessions.create()` returns a 400 validation error, however cleanly the agent saved.

Session overrides apply to the coordinator and its `self` copies, while roster agents referenced by ID keep their own configuration. Make the override's pin match theirs: the same value if they are pinned, unset if they aren't.